**Q: I design agent systems and want the big picture. Where do skills sit in the overall architecture Anthropic has in mind?**

Anthropic describes the emerging agent architecture as a combination of four layers:

1. The agent loop is the core reasoning system that decides what to do next.
2. The agent runtime is the execution environment, made up of code and a filesystem.
3. MCP servers are the connections to external tools and data sources.
4. The skills library holds domain expertise and procedural knowledge, packaged as Agent Skills.

Anthropic sums up the purposes this way: "the loop reasons, the runtime executes, MCP connects, and skills guide." It says this separation makes the system comprehensible and allows each piece to evolve independently.